The HTTP method alone does not reveal the IAM action for Claude Managed Agents environment work on Claude Platform on AWS. Observing work, meaning listing it, reading one item or fetching stats with `GET` on `/v1/environments/{id}/work`, `/work/{work_id}` or `/work/stats`, takes `GetEnvironment`. Handling work is separate: polling with `GET /v1/environments/{id}/work/poll`, posting to `/work/{work_id}`, and calling its `/ack`, `/heartbeat` or `/stop` routes all take `ProcessEnvironmentWork`.